Each night after closing, a restaurant's ordering agent checks stock counts through several tools and drafts supplier orders. It runs on Claude Sonnet 5.5, and the developer wants it to start working without reasoning first.

On the Claude API, Claude Sonnet 5.5 turns thinking off with the `"between_tools"` thinking type, which it takes in place of `"disabled"`. Effort, set in `output_config.effort`, has to be `high` or lower.

```json
{
  "model": "claude-sonnet-5-5",
  "thinking": {"type": "between_tools"},
  "output_config": {"effort": "high"}
}
```

With this setting, Claude Sonnet 5.5 does not think before responding, although the short updates it writes between tool calls still return as `thinking` blocks. No other model accepts `"between_tools"`. If the restaurant later switches the agent to a different Claude model, the `thinking` value has to change along with the model ID.